**Side by side: the two code execution result blocks in the Anthropic Go SDK**

Code execution is a server-executed tool on the Claude Messages API, and a Go program can meet its output in two block types. `CodeExecutionTool20260521Param` returns `BashCodeExecutionToolResultBlock`. If another tool in the request lists code execution in its `AllowedCallers`, as `web_search_20260209` and later do by default, the output can arrive as `CodeExecutionToolResultBlock` instead. In both, `b.Content` is a union, so `b.Content.Type` is inspected first.

| | `BashCodeExecutionToolResultBlock` | `CodeExecutionToolResultBlock` |
|---|---|---|
| Branches needed | Two | Three |
| Readable result | `"bash_code_execution_result"` | `"code_execution_result"` |
| Encrypted result | No branch | `"encrypted_code_execution_result"` |
| Any other type | Read `b.Content.ErrorCode` | Read `b.Content.ErrorCode` in `default` |
| Where to loop over files | Inside the result branch | After the switch |

The extra branch exists because an encrypted result has no readable stdout. What remains to report is the exit code, `b.Content.ReturnCode`, and the error stream, `b.Content.Stderr`.

The last row concerns `b.Content.Content`. The repeated name is correct: the inner `Content` is the list of files that Claude generated, and each entry has a `FileID`. Placing that loop after the three-way switch means files from encrypted results are gathered too.

A third block type in `response.Content` records the call itself rather than its result. `ServerToolUseBlock` gives the server tool's name and the raw JSON of its input:

```go
for _, block := range response.Content {
    switch b := block.AsAny().(type) {
    case anthropic.ServerToolUseBlock:
        fmt.Println("tool:", b.Name, "input:", b.JSON.Input.Raw())
    }
}
```

The two result cases go in this same type switch.